**Who can close an inactive MCP discussion group**

Activity can dry up in a Model Context Protocol (MCP) group devoted to discussing a problem, or the need for the group can pass. For an interest group, which is the name for this Facilitator-led type of group, either circumstance allows retirement. The authority to retire it rests with the project's Core Maintainers or Lead Maintainers.